Spending on a freight-quote assistant has climbed, and the team is drafting a setup where a small Claude model handles most requests and a larger one steps in occasionally. They have not yet learned what their current model does at other settings.

That measurement comes first. On the Claude API, the effort parameter governs how much thinking, tool calling, and self-verification a model does, and it should be swept on the team's own workload before a second model is added. They take a sample of real quote requests and run it at two or three effort levels. The resulting curve of quality against cost is the baseline that any multimodel strategy has to beat.

Each level needs its own session. Changing top-level effort mid-session invalidates the prompt cache, which distorts the comparison between levels.